A problem that showed up across several recent sessions can be reported with those sessions attached: you can include the current one together with others from the same project over the past 24 hours or 7 days. Leaving the choice unchanged limits the report to the session you are in. You make this selection in the Claude Code feedback dialog, before the report is submitted.